Keeping a view of competitors current means watching seven kinds of movement. Key hires and job postings hint at a rival's strategic direction, while changelogs, blog posts and press releases show its launches and feature releases. Changes to pricing and packaging, funding rounds and acquisitions, partnership announcements, and coverage by analysts and reviewers also belong on the watch list, as do customer wins and losses, with particular attention to a company's own. This monitoring checklist appears in the competitive-brief skill of Anthropic's product-management plugin.